The owner of a small bakery chain wants one place to make a menu mockup, an investor presentation, a staff handbook, a sales view and a short animated clip. He wonders whether Claude covers all of these or only text.

Claude Artifacts includes five named tools: Claude Design, Claude Slides, Claude Docs, Claude Dashboards and Claude Motion. An artifact is anything Claude makes for the user, and the kinds Anthropic lists include designs, decks, documents, dashboards and animations, which match the items on his list.

Anthropic presents Artifacts as a way to make polished content through a conversation with Claude. The owner describes what he needs in the chat, and afterward he can steer and edit the result at any time, share it, or export it. Availability differs by plan: Dashboards and Motion are in beta and are limited to certain plans.